Moda's listing in the Claude marketplace suggests three example prompts to try with Claude: "Turn this sales call into a follow-up deck," "Make three Meta ad concepts in our brand," and "Create a one-page PDF from this brief." The examples correspond to three of the design plugin's output types, namely a presentation, Meta ads, and a PDF document.